**If the Claude apps gateway boots cleanly, its client certificate must still be valid, right? I assumed an expired one would stop it from starting.**

That assumption is wrong. With certificate client authentication (`oidc.token_endpoint_auth_method: private_key_jwt`, Claude Code v2.1.284 or later on the gateway server), the Claude apps gateway starts even when its certificate has expired or isn't valid yet. It logs a warning instead, saying that sign-ins and session refreshes will fail until you replace the certificate.

A running process therefore doesn't prove the dates are good. Read the boot log after a restart: it carries that warning, and the `oidc: client authentication private_key_jwt` line shows the expiry. Since the gateway reads the certificate once at boot, restart it after putting a replacement in place.